**Beyond input and output totals, does a Claude API response's `usage` object hold anything worth logging for cost analysis?**

Two fields make a cost profile noticeably sharper, provided the response carries them. The first is `usage.output_tokens_details.thinking_tokens`, which meters the tokens Claude spent thinking, so that spend becomes a direct reading instead of an inference. The second is `usage.iterations`. When a request runs a server-side step, compaction for example, the tokens of that step are itemized there, and you should add up the iterations rather than rely on the top-level counts alone. Since a given response may not include either field, have your logger record them when they appear and tolerate their absence.